**Claude Desktop on 3P behind a corporate proxy**

Claude Desktop on 3P works behind a corporate HTTP proxy without extra configuration in most environments. Three kinds of network need setup. To use a proxy other than the one in the operating system's settings, an administrator pins a proxy from managed configuration, which requires Claude Desktop 1.44121.1 or later. If the proxy inspects TLS traffic, devices must trust its certificate. If the proxy asks for a username and password, the device needs a local forwarding proxy.